The `CLAUDE.md` of the Chat SDK × Claude Managed Agents quickstart gives Claude an ordered procedure for when a user asks to set up, get working or debug the project. Step one is to invoke the `/claude-api` skill, which loads the full Managed Agents API reference, and use it as the source of truth for SDK calls: "Don't guess field names." Step two is to read `./skill.md` and walk the user through it. Only after the base bot works does Claude offer extensions, editing `setup/agent-config.ts`, `setup/create-agent.ts` and/or `src/managed-agents.ts` for the ones the user chooses.